Most of the code in a garden-center chatbot has nothing to do with plants. It sends a request, looks at why Claude stopped, executes whichever functions were asked for, adds the outputs to the history, and goes around again. The developer would rather spend that effort on the inventory functions.

The Claude SDKs include a tool runner for this: an abstraction that performs the agentic loop (call the API, check `stop_reason`, run tools, append results, repeat) on the developer's behalf. Three chores move inside it:

- error wrapping, when a tool fails
- result formatting, for what gets sent back to Claude
- conversation management, across the successive requests

The tool runner sits in the beta messages namespace, and in Python the entry point is `client.beta.messages.tool_runner()`. The chatbot's code then consists of the tool functions, one call to the runner, and a step that reads the final message.